**Glossary: five terms you meet when working with Claude Haiku 4.5**

Claude Haiku 4.5 is a legacy Claude model that is still available; Claude Haiku 5.5 is the current Haiku model. These terms come up when calling Haiku 4.5 or reading about it.

**Pinned snapshot.** The dated model ID on the Claude API. For Claude Haiku 4.5 it is `claude-haiku-4-5-20251001`.

**Alias.** A shorter name offered for convenience. On the Claude API, `claude-haiku-4-5` resolves to the pinned snapshot `claude-haiku-4-5-20251001`, so the two names reach the same model.

**`bedrock-runtime`.** The Amazon Bedrock endpoint that carries the InvokeModel and Converse APIs. Claude Haiku 4.5 is served there under `global.anthropic.claude-haiku-4-5-20251001-v1:0`. The model has a second Bedrock ID, `anthropic.claude-haiku-4-5`, which is listed for Amazon Bedrock itself. A developer who says "the Bedrock ID for Haiku 4.5" therefore needs to say which of the two is meant.

**System card.** Anthropic's record of the safety evaluations run on a model and the decisions made about deploying it. The one for Claude Haiku 4.5 is hosted at https://www.anthropic.com/claude-haiku-4-5-system-card.

**System prompt (claude.ai and the Claude apps).** The prompt that Claude Haiku 4.5 runs with in those products. Anyone can read its text at https://platform.claude.com/docs/en/release-notes/system-prompts/overview#claude-haiku-4-5.

The last two entries sound alike and are easy to swap. The system card reports on evaluation and deployment, while the system prompt is text that the model is given on claude.ai and in the Claude apps. They also live on different sites: the card on www.anthropic.com, and the prompt among the release notes on platform.claude.com.